Before a quarterly review, a marketing analyst must explain where her brand's retail ad money went and why its ads seem to appear less often in some spots than before.

Adspirer Retail Media Ads, the Claude marketplace plugin for Amazon Ads and Walmart Connect, provides reporting for both questions. Its analytics cover ACoS, TACoS, ROAS, CPC, CTR, conversion rate, impression share and spend. For the money question, she can use its wasted-spend audits and search-term reporting, which the listing says are there "so you know where every dollar went." For the visibility question, she turns to placement-level reporting, which breaks results out by ad placement and shows where the brand is winning impression share and where it is losing it.